Seven collectors are sketched on a whiteboard at a freight forwarding company: members, activity, plugins, connectors, allowed network addresses, spending caps and usage charts. The developer holds one audit credential for Claude Enterprise and needs to know which collectors it can feed.

An Enterprise Admin API key with `read:org_audit` calls these endpoints:

1. All read endpoints of Admin API user management
2. All read endpoints of the Compliance API
3. All Plugins API `GET` endpoints
4. All Connectors API `GET` endpoints (in beta)
5. The IP allowlist read endpoint (in beta)

The first five collectors map onto that list. The last two don't, because the scope includes no other API, and the Spend Limits API and the analytics APIs sit outside it. A key can combine scopes from several APIs, so the primary owner can select `read:spend_limits` and `read:analytics` for those collectors.